Hoping to mark more of each request as reusable, the developer of a theater box office assistant considers pasting tool descriptions into the system prompt. So far the only caching code in this Java project sits on a system text block, and it looks like the only place the marker can go.

That workaround isn't needed. Prompt caching on the Claude API is requested with a `CacheControlEphemeral` marker, and the Claude Java SDK accepts it in more places than `TextBlockParam`. The same `.cacheControl(CacheControlEphemeral)` call exists on `Tool.builder()`, which builds a tool definition, and at the top level of the request on `MessageCreateParams.Builder`.

```java
// on a tool definition
Tool.builder()
    .cacheControl(CacheControlEphemeral.builder().build())

// at the top level of the request
MessageCreateParams.builder()
    .cacheControl(CacheControlEphemeral.builder().build())
```

After choosing a placement, check `response.usage().cacheReadInputTokens()` to verify hits.